Before a month has ended, a finance team can already reconcile the bank account for everything except last-day activity, look through open purchase orders for possible accruals and gather details of unusual transactions it knows about. It can also check that sub-systems (ERP, payroll, banking) run normally, match the payroll schedule to the close timeline, confirm cut-off procedures with accounts payable, accounts receivable, payroll and treasury, and send every contributor the close calendar with deadline reminders. Anthropic's `close-management` skill, in the finance plugin of knowledge-work-plugins, groups these seven items as the pre-close phase, set in the month's last 2-3 business days.